Before opening her first pull request, a backend programmer wants to tidy her new module so that reviewers of anthropics/anthropic-sdk-rust, Anthropic's Rust SDK for the Claude API, have nothing to say about its form.

The layout and formatting rules in the repository's CLAUDE.md give her a checklist for hand-written code:

- A module that has a folder is `foo/mod.rs`, never `foo.rs` beside `foo/`.
- Imports from one crate are one `use` statement, which is rustfmt's `imports_granularity = "Crate"`.
- The contents of `json!` are formatted as JSON: `{ "a": 1 }` on one line if it fits, otherwise one key or item on each line.
- `#[path]` is not allowed.
- An `allow(dead_code)` has a reason that says when it can go.

If she silenced a warning about unused code, the last rule means she must write down when that allowance can be removed.